**Q: My config tool fills every field that I don't manage with `null`. Is that harmless for `reply_mode` in the Claude Tag API?**

Only for some targets. In the Claude Tag API (beta, for Claude Enterprise organizations only), `reply_mode` controls how Claude takes part in a Slack channel, and `null` has two possible outcomes. A workspace, or a channel that stores no reply mode, isn't changed. A channel that already stores a mode refuses the request with `400`, because a stored reply mode can't be cleared.

Each setting is optional in a request, so have the tool omit `reply_mode` when it doesn't manage it. When you do want Claude's default behavior back in a channel, store `automatic` with Update Slack Channel:

```json
{"settings": {"reply_mode": {"type": "automatic"}}}
```